**My tool dispatcher has cases for every tool we use. Should I add ones for `code_execution` and `tool_search` now that we're turning them on in the Claude API?**

Leave them out of the dispatcher. `code_execution` and `tool_search`, along with `web_search` and `web_fetch`, are server tools: Anthropic runs the code. Your part is to enable the tool in the request, and the server handles the execution.

An application never builds a `tool_result` block for any of these four. That block is how you report the output of client-executed tools, the ones your own code runs. For server tools, the response shows what ran and what came back in `server_tool_use` blocks. Do account for a paused server-side loop (`pause_turn`) and for turns that also call a client tool.